**Q: I stored an OAuth credential for MCP in one of my vaults. Does the Claude API beta offer a way to check it?**

It does, through the endpoint named Validate an MCP OAuth Credential. The call is a `POST` to the `/mcp_oauth_validate` subpath of the credential:

```http
POST /v1/vaults/{vault_id}/credentials/{credential_id}/mcp_oauth_validate
```

Because credentials are nested under vaults, the path needs two IDs: `{vault_id}` for the vault that holds the credential and `{credential_id}` for the credential being validated. The final segment is lowercase with underscores. A `GET` on the same path without that segment is a different operation, Retrieve a Credential.